Novelists using a co-writing tool have a "condense this chat" button that asks the API to shrink the history on request. It worked until the developer moved chats to server-held conversations. Now every press returns a 400.

Two Claude Messages API features are colliding. Message threads (beta header `message-threads-2026-08-12`) keep the conversation on the server, and compaction on demand is not available with them. A request that carries `thread` gets a 400 in either of these cases:

- it sets the `compaction` parameter;
- it sends a `compaction` block with the `compact-2026-09-04` beta header.

The second case means that trading the parameter for a block doesn't get around the limit. To keep the button, the tool writes the summary in its own code and sends it as an ordinary message in a new create request (`"thread": {"type": "create"}`), with `system` and `tools`.